**Q: My chat agent on the Claude API sends a lot of the same material on every turn, and it bugs me that it gets processed from scratch each time. Is there a feature for that?**

Yes, that feature is prompt caching. It reuses your tokens on subsequent turns instead of reprocessing them. In the Claude Cookbook guide "Cost Optimization on the Claude API," it is the first lever after preparation (a working build on a capable model, an eval and a measured baseline), ahead of input token management and well ahead of changing models. You can watch it through the response's `usage` block, where `cache_creation_input_tokens` counts tokens written to the cache and `cache_read_input_tokens` counts tokens read from it. The price of a cache read differs by model.